RocketReach's listing in the Claude marketplace says the service can be tried for free at rocketreach.co, with the line "Try for free at rocketreach.co." RocketReach is a connector that finds verified work emails, phone numbers and company data within a Claude conversation. The listing also notes that the depth of buyer intent data depends on the user's plan.